Helena manages engineering programs and is good at running meetings and keeping people aligned. She would like to head one of the topic groups in the Model Context Protocol (MCP) project, but she cannot merge pull requests and believes that rules her out.

The roles that fit her are Working Group (WG) Lead and Interest Group (IG) Facilitator. SEP-2148, MCP Contributor Ladder (created 2026-01-15, status Final and preserved as a historical record), defines them as a special form of community leadership centered on facilitation and coordination rather than merge authority. Maintainer status is therefore not required, although Member status on the ladder is. To learn how the groups actually run, Helena should read the companion proposal, SEP-2149: MCP Group Governance and Charter Template. It holds the full rules on participation tiers, the decision-making process, meeting requirements and group lifecycle.